A workspace's **Enterprise Frontier Safeguards** card (the feature is in beta) holds two destination settings. **Sealed Safety Data storage** says where Anthropic sends encrypted prompts, responses, and model reasoning. It must be set, and the only storage it offers is your own. **Safety Case and Transcript storage** says where Anthropic sends Safety Cases along with Transcripts, the readable copies of prompts and responses. This second setting treats the two as a pair: they go to the same bucket, and you can't pick one and leave out the other.